A data scientist signed in with her Google account inside the desktop app, and local chats work. She now wants a Code session on a remote Linux machine over SSH and wonders whether her login carries over.

In Claude Desktop on 3P, the answer depends on the provider. The Google sign-in enabled by `inferenceVertexOAuthClientId` is used by Code sessions over SSH only with Claude Models on Google Cloud (the offering Anthropic operates) and its default scopes. On Vertex AI, now called Google Cloud's Agent Platform, or with wider scopes, the token stays on her own computer.

Her company uses Vertex AI, so she signs in on the remote machine itself. Each user runs this command on each Linux or macOS host:

```
gcloud auth application-default login --no-launch-browser
```